**The approve-everything loop and its limits**

The approve-everything loop for Claude Managed Agents (beta) reacts to `session.status_idle`. On `requires_action` it allows each call listed in `stop_reason.event_ids`, and on `end_turn` it exits. Restrict it to sessions that have no custom tools and don't run in a self-hosted sandbox. In Python:

```python
with client.beta.sessions.events.stream(session.id) as stream:
    for event in stream:
        if event.type == "session.status_idle" and (stop_reason := event.stop_reason):
            match stop_reason.type:
                case "requires_action":
                    for event_id in stop_reason.event_ids:
                        client.beta.sessions.events.send(
                            session.id,
                            events=[
                                {
                                    "type": "user.tool_confirmation",
                                    "tool_use_id": event_id,
                                    "result": "allow",
                                },
                            ],
                        )
                case "end_turn":
                    break
```